**Q: Our retention period passed two days ago, and one Code session in Claude Desktop is still there. Is retention broken? This is a third-party deployment.**

It may be working as designed. Claude Desktop v18.19841.1 (2026-12-01) changed session retention in third-party (3P) deployments to handle a failed cleanup this way: when a Code session's conversation history can't be cleaned up, the app keeps the session past its retention period. It then tries again about a day later, or sooner if the app restarts.

If a failed history cleanup is what kept your session, restarting Claude Desktop brings the next attempt forward.